`STABLE_SYSTEM` in the Anthropic Python SDK call below holds the prompt that never changes, sent as a text block with `cache_control` so that it is cached. The new operator instruction does not go there. It is the last item of `messages`, after the earlier `history` and the latest user turn, and it has the role `system`. The Claude API calls this a mid-conversation system message. `MODEL_ID` must name a model that supports it, or the API returns a 400.

```python
response = client.messages.create(
    model=MODEL_ID,
    max_tokens=16000,
    system=[{"type": "text", "text": STABLE_SYSTEM, "cache_control": {"type": "ephemeral"}}],
    messages=history + [
        {"role": "user", "content": user_message},
        {"role": "system", "content": "Terse mode enabled - keep responses under 40 words."},
    ],
)
```